**Loading instructions only when a task needs them**

A system prompt can hold instructions that only some tasks use, yet every Claude API call that includes them has to process those tokens. Moving such instructions out of the system prompt, to be loaded on demand, means tasks that never need them carry less input. Tool search offers this on-demand pattern, called progressive disclosure, for tools; the counterpart for instructions is Skills. An eval should decide whether the move is worthwhile, because deferring can cost another call or additional tokens later.